Cache read pricing, the charge for reading tokens from the prompt cache, is a share of each Claude model's base input price, and the share varies by model. Claude Fable 5.2, Claude Mythos 5.2, Claude Fable 5.1, and Claude Mythos 5.1 charge 2.5%. Claude Opus 5.6, Claude Opus 5.5, Claude Sonnet 5.6, and Claude Sonnet 5.5 charge 5%. The standard rate, which applies outside those exceptions, is 10%.